A game developer returns to a project after several weeks away. She remembers setting up a handful of automatic warnings in Claude Code but not which ones, and she wants to switch one off for today without hunting through files.

The hookify plugin, in Anthropic's claude-plugins-official repository, has three helper commands besides its main `/hookify` command. To see every rule she has, she runs:

```
/hookify:list
```

To enable or disable existing rules through an interactive interface, she runs:

```
/hookify:configure
```

And when she forgets how the plugin works, this shows help:

```
/hookify:help
```

For her goal, `/hookify:list` tells her what exists and `/hookify:configure` lets her turn off the one she doesn't need. Hookify applies enable and disable changes without a restart.